**Cleaning up an MCP connection at shutdown in Python**

A Python program connected to an MCP server has resources that must be carefully cleaned up when it shuts down. The object carrying that requirement is the MCP Python SDK's client session, which also performs the low-level communication with the server. Making the cleanup automatic is the reason to put a class of one's own around the session, and in the Claude Academy course "Claude with Amazon Bedrock" that wrapper is the custom MCP Client class.